**Activating an output style from a TypeScript Agent SDK app**

There are two places to turn on an output style for a `query()` call in the TypeScript Agent SDK: a settings file, or the inline object passed through the `settings` option. The top level of `Options` is not one of them, since no such field exists there. In both valid locations the string key is `outputStyle`. The example uses `myStyle` for the style's name.

```typescript
import { query } from "@anthropic-ai/claude-agent-sdk";

for await (const message of query({
  prompt: "Hello",
  options: { settings: { outputStyle: myStyle } },
})) {
  console.log(message);
}
```